A data engineer wants to try policy-governed agent sandboxes on her work MacBook, but the laptop's endpoint protection will not let the sandbox vendor's host programs run. She assumes she needs a different machine.

She does not. The openshell-policy reference implementation (`managed-agents/self-hosted-sandboxes/openshell-policy` in Anthropic's claude-quickstarts repository) has an appendix on running the NVIDIA OpenShell gateway in Docker. OpenShell supplies the sandboxes in which Claude Managed Agents sessions run their tools. The appendix is written for machines where OpenShell's host binaries cannot run, and macOS with endpoint protection is its example.

Following it replaces the usual first step of running the `../openshell` demo. The machine needs only Docker, `jq`, Python and the `ant` CLI. Nothing of OpenShell's has to be installed on the laptop, because the OpenShell pieces run in Docker.